Kenji heads customer support at a retailer and wants to decide personally which agents get into the company's Claude Enterprise organization, since only part of the team is in this quarter's pilot. He has switched on approval for new members and is about to post a joining URL in the department channel, expecting to vet each request.

The URL, called an invite link, is the wrong choice here. On Team and Enterprise plans, people who join via invite link are added automatically regardless of the new member approval setting. The exceptions are narrow: university email addresses on some plans follow the setting, and requests wait for an admin when the seat limit has been reached. An admin who needs to review members before they join should share individual email invitations instead, so Kenji invites each pilot agent by email.